"Agent" has a specific meaning in Claude Managed Agents, which is in beta: it names a stored configuration that sets a persona and a set of capabilities. Five parts are bundled in it: the model, the system prompt, the tools, the MCP servers and the skills. Together they shape how Claude behaves during a session. The configuration is reusable, so many sessions can run on it, and it is versioned.